# Troubleshooting SessionStart hooks in Claude Code

`SessionStart` hooks are handlers that Claude Code runs when a session starts or resumes. These entries cover common surprises with them.

**My prompt doesn't go out right after I start a terminal session or run `/clear`.**
This is expected. Claude Code holds the prompt until the synchronous `SessionStart` hooks finish, so that Claude has the context they provide. Press `Esc` during the wait to pull the prompt back into the input.

**Claude answered without the context from my plugin's hook.**
The wait has an exception. If a plugin finishes loading after the session starts, the prompt can reach Claude without the context from that plugin's hooks.

**I wrote my `SessionStart` hook as an HTTP endpoint or an LLM prompt.**
The event supports two hook types: `type: "command"` and `type: "mcp_tool"`. Rewrite the handler as one of those.

**My script fails on the `model` field after `/clear`.**
The `model` field identifies the active model, but Claude Code can leave it out. It may be absent after `/clear`, or when a session is restored through conversation recovery. Test for the key before using it. This Python command hook reads its input from stdin and handles the gap:

```python
import json, sys

data = json.load(sys.stdin)
if "model" in data:
    print(f"The active model is {data['model']}.")
if "agent_type" in data:
    print(f"The session's agent is {data['agent_type']}.")
```

Claude Code adds a `SessionStart` hook's plain-text stdout to Claude's context, so the printed lines reach Claude.

**The `agent_type` field is missing.**
This optional field carries the agent name, and it is present when you launch with `claude --agent <name>`. The script above guards it the same way it guards `model`.